**Worked example: correcting a draft Claude skill**

Suppose a developer drafts a Claude skill for sprint planning. The folder is called "Sprint Planner", the file is `skill.md`, the name is "Claude Sprint Planner", and the description reads only "Plans sprints", with an XML tag pasted around it. Anthropic's Complete Guide to Building Skills for Claude gives rules that catch each problem.

1. **Folder and file.** The development checklist calls for a kebab-case folder name (lowercase and hyphenated), so the folder becomes `sprint-planner`. The file must be spelled exactly `SKILL.md`.
2. **Name.** Spaces and capitals are not accepted in the `name` field. The first word must go as well, because "claude" and "anthropic" prefixes are reserved and forbidden in skill names.
3. **Tag.** The checklist says no XML tags (< >) anywhere. In frontmatter, angle brackets are forbidden as a security restriction. Code execution is forbidden there too, as safe YAML parsing is used.
4. **Description.** It needs both WHAT the skill does and WHEN to use it, with specific trigger phrases. There is room to expand, as descriptions may reach 1024 characters.

The corrected YAML frontmatter has the two required fields, `name` and `description`, between `---` delimiters:

```yaml
---
name: sprint-planner
description: Builds a sprint plan from a task list. Use when the user says "plan the sprint".
---
```

The developer could add custom metadata fields using any standard YAML type, meaning strings, numbers, booleans, lists or objects. For a further check, the skill-creator skill, built into Claude.ai and available for Claude Code, assesses skills and gives recommendations when asked "Review this skill and suggest improvements". It also generates skills from descriptions, prompted with "Help me build a skill using skill-creator".